**Naming options and modeling state in `@anthropic-ai/sdk`**

Whether a name is camelCase or snake_case in the Anthropic SDK for TypeScript depends on where it goes: a value passed to the API as-is retains its snake_case wire name, and an option that never leaves JavaScript is camelCase. For a state that has several cases, the style notes in the repository's CLAUDE.md prefer a single discriminated union to parallel maps. To prevent a list and its type from drifting apart, they have the type derived from one constant, written `(typeof X)[number]`.